**I administer a Claude apps gateway for people using Claude Desktop. Can my policy carry the newer Desktop keys, and can I tag the telemetry so I can tell where it came from?**

Both arrived in Claude Code 2.1.281 (September 23, 2026). That release added gateway support for newer Claude Desktop keys in `desktop` policy blocks, including `blockReadsOutsideWorkingDirectories` and `disableBypassPermissionsMode`, so those keys can go in the `desktop` block of your policy.

For tagging, the release added `telemetry.resource_attributes` to the Claude apps gateway config. It puts fixed labels on the telemetry of Claude Desktop sessions and of `/login` sessions. The labels are fixed values that you write in the gateway config.